**One request, one pipeline**

Some applications contain several processing pipelines, each equipped with its own prompts, tools or workflow, yet any single user request should pass through just one of them. Something has to choose which. That job belongs to a router, a component that sits after the user's input and categorizes it, and Claude usually fills the role. Input, router, and forwarding to exactly one specialized pipeline together describe the general architecture of a routing workflow.